A photographer who codes on the side wants people installing his local tool server to choose a folder by clicking rather than typing a path. A later version will also need a secret token stored somewhere suitable.

Both needs go in the `user_config` block of an MCPB manifest, MCPB being a local MCP server packaged with its runtime. It defines install-time settings surfaced in the host's UI:

```json
"user_config": {
  "rootDir": {
    "type": "directory",
    "title": "Root directory",
    "description": "Directory to expose. Defaults to ~/Documents.",
    "default": "${HOME}/Documents",
    "required": true
  }
}
```

As the `build-mcpb` skill in Anthropic's mcp-server-dev plugin explains, `type: "directory"` renders a native folder picker, and `sensitive: true` stores the value in the OS keychain, which suits the token. The `default` can use `${HOME}`. The skill's `references/manifest-schema.md` lists all fields.